**Old file reads keep costing context**

A file that an agent read many turns ago is still in the conversation history, and its tokens count against the context budget on each later turn. The same holds for API responses returned by tools. An agent rarely needs to see such raw output again once the call is deep in the history, and a repeat tool call brings it back when it does. For re-fetchable content like this, the Claude API offers tool-result clearing, a beta feature and among the safest, lightest-touch means of getting the space back.